Some features get turned off, Access Transparency (a record of Anthropic personnel access to the data it covers) may come on for good, and there is no way to undo the action. All three effects follow from one choice in the Enterprise Frontier Safeguards beta on Claude Platform on AWS: attaching a customer-managed key to a workspace. You're free to skip it, and it is the only setup step for which that is true.